The worked example in the inbox-manager triage rules, from Anthropic's Small Business plugin, shows a morning email summary for a made-up business called Okonkwo Mechanical. The summary has sections titled "Needs you," "Drafted and waiting" and "Handled," plus a fourth titled "Handed off." In that last section of the fictional inbox, two vendor bills are passed to `ap-processor` and one web form inquiry is passed to `speed-to-lead`.